**Research agent on Claude Sonnet 5, effort at `medium` to save tokens. It runs too few searches. Any setting to change before I rewrite the prompt?**

Raise the effort. The effort parameter trades capability against speed and token spend, and on Claude Sonnet 5 it also works as a lever for tool usage. In agentic search and in coding, the `high` and `xhigh` settings show substantially more tool usage.

Since `high` is the default on Claude Sonnet 5, moving down to `medium` took you off one of those two levels. When you go back up, leave headroom in `max_tokens`, so the model has room for both thinking and tool calls. If effort alone isn't enough, the prompt can also tell the model when and how to use its tools.